When a nonprofit's agreement with Anthropic says one thing about data and a plain-English explanation says another, the agreement wins. Most organizations on a Claude Team plan entered that agreement by accepting the Commercial Terms when they signed up. This caveat applies to the data-handling summary in Claude Academy's nonprofit tutorial for Team and Enterprise plans, which condenses Anthropic's public documentation and should not be read as legal advice.